Everyone in operations knows the OEE (overall equipment effectiveness) number by heart, and a wrong one costs the entire report its trust, according to `time-config.md` in the Claude for Manufacturing plugin. An incorrect shift boundary is enough to cause this, since availability is computed against planned production time and every OEE figure goes wrong with the boundary. The skill exposed to this failure is `daily-production-report`.